**Q: What does the expansion-kickoff skill in Anthropic's employment-legal plugin actually do?**

It starts an international expansion project for a new country. `expansion-kickoff` belongs to the employment-legal plugin in Anthropic's claude-for-legal GitHub repository, and it covers five jobs. First it gathers intake. It then runs EOR vs. entity framing, meaning the choice between an employer of record and a legal entity, drafts cross-functional questions, and surfaces flags specific to the country. Finally it creates a persistent tracker for that country's expansion. As with everything the plugin produces, the output is a draft for attorney review, not a legal conclusion: a lawyer reviews, verifies and decides.